`claude-cli://` deep links open Claude Code, and the form `claude-cli://open?q=…` pre-fills a prompt. Claude Code 2.1.85 (March 26, 2026) extended these queries to support up to 5,000 characters and added a "scroll to review" warning for long pre-filled prompts. Version 2.1.84, released the same day, made deep links open in the user's preferred terminal instead of whichever terminal came first in the detection list.